"Beta Service" is the label that applies to Claude Platform OAuth, which includes Linked billing apps. The term means prerelease software. Anthropic provides it under your agreement with Anthropic, for example the Commercial Terms of Service, together with the Service Specific Terms. While the beta lasts, the endpoints, parameters and behavior of Claude Platform OAuth can change, and the service might not be suitable for production use.